A developer prototyped a sales-report agent on the Claude API with Claude Opus 5.6, giving it a token allowance for each report so that it would pace its tool calls. Production will run on Microsoft Foundry (hosted on Azure), and she needs to confirm that the setup transfers.

That allowance is a task budget, an advisory token count for a full agentic loop. It is a beta Messages API feature, set in `output_config.task_budget` with the header `task-budgets-2026-03-13`. On Microsoft Foundry (hosted on Azure), task budgets support only six models: Claude Opus 5.5, Claude Opus 5, Claude Opus 4.8, Claude Sonnet 5.6, Claude Sonnet 5.5 and Claude Haiku 5.5.

Claude Opus 5.6 is not listed there, and neither are Claude Opus 4.7, the Fable models or the Mythos models. To keep the task budget on the Azure-hosted option, she switches to one of the six, such as Claude Opus 5.5.